An engineer scripting a title banner across the top of an Excel sheet joins eight cells into one, then tries to put text in them, and the script fails with an error.

This is the Office JS merged-cell pitfall described in the comps-analysis skill of Anthropic's anthropics/financial-services repository, a skill for building comparable company analyses. Calling `.merge()` and then setting `.values` on the merged range throws `InvalidArgument`, because the range still reports its pre-merge dimensions. The skill's fix reverses the order: write the value to the top-left cell alone, then merge and format the full range.

```js
ws.getRange("A1").values = [["TECHNOLOGY — COMPARABLE COMPANY ANALYSIS"]];
const hdr = ws.getRange("A1:H1");
hdr.merge();
hdr.format.fill.color = "#1F4E79";
hdr.format.font.color = "#FFFFFF";
hdr.format.font.bold = true;
```

The text goes into `A1` while it is still a single cell, and `A1:H1` is merged and styled afterward.